**Q: What does a teacher actually see when a faceted shared item from `lesson.json` lands on a teacher page in `k12-lesson-plan-creation`?**

A faceted item has the shape `{teacher: …, student: …, stimulus: [blocks]}`, and on a teacher page it renders in a fixed order. Any `stimulus` blocks come first, then the teacher facet as plain script, then the student facet as one "Students see" line. If the teacher facet is written as a list of strings, each move gets its own line, which is the glanceable form for any script with more than two moves. Since the student text prints right beside the script, the script points to it, as in "read the story in the box aloud", rather than quoting it again.